Model selection has no bearing on whether rubric-driven iteration in Claude Managed Agents counts as beta. A developer who replaces `claude-opus-4-6` with `claude-mythos-5-2` has changed the model and is still working with a beta feature. The feature in question is outcomes, where a session is told what the result should look like and the agent revises until a grader is satisfied or iterations run out. It is in beta on every model, with no model listed as an exception.